**A script's call failed after a stop, but the event stream shows nothing for it. Where did it go?**

Check which stop you hit. On the primary thread of a Claude Managed Agents session (beta) with async tools, two stops cause the new tool calls of open scripts to fail: reaching the budget, and a refusal by the agent. Calls that fail this way produce no event at all, so the stream has nothing to show you. After a refusal, the failures continue until the agent produces a response that isn't a refusal. The remaining stops, namely `billing_error`, the tool use limit, the compaction limit and other `exhausted` errors, still allow new calls to run.